No DMCA takedown notice or counter-notice is meant to reach its final written form in Anthropic's ip-legal plugin without passing a warning gate first. The gate covers the perjury statement, §512(f) liability and, for counter-notices, the admission of federal jurisdiction. According to the plugin's takedown skill, published in the claude-for-legal repository, the gate is not bypassed and runs on every use of the two drafting modes, `/ip-legal:takedown --send` and `/ip-legal:takedown --counter`.